`ANTHROPIC_BASE_URL` set to `http://127.0.0.1:8400` points the `ant` CLI at a local self-hosted Claude Managed Agents server, but it causes trouble in a terminal that runs `docker compose up`. Compose passes the variable to the server, which then calls itself instead of the Claude API. The readiness check stays `degraded`, or every turn fails. To recover, switch to a terminal where the variable isn't set and run:

```bash
docker compose up -d
```